**Q: Total beginner here! My company is pretty large and I've just been told to "look into MCP." I found a group with "Enterprise" in the name, so is that where I ask how to get my first server running?**

That group isn't set up for it. The Model Context Protocol (MCP) Enterprise Interest Group explicitly excludes general MCP support and onboarding from its scope. Working at a large company doesn't change that, because the group's subject is enterprise deployment challenges, not introductory MCP topics. It becomes relevant once you run into production gaps, for example around authentication integration, gateway behavior or scalability, that the protocol doesn't yet address.